**Q: I just joined a small accounting team and we have Anthropic's finance plugin installed. When would I reach for the financial-statements skill? I'm not sure which of my tasks it fits.**

The description of the financial-statements skill, in the finance plugin of Anthropic's knowledge-work-plugins repository, names five situations:

- preparing a monthly or quarterly P&L (profit and loss statement)
- closing the books when material variances need to be flagged
- comparing actuals to budget
- building a financial summary for leadership review
- looking up GAAP presentation requirements and period-end adjustments

If your task matches one of these, the skill is intended for it. Keep in mind that it does not provide financial advice, and qualified financial professionals should review its statements before they are used in reporting or filings.